**`SELF_HOSTED_AGENT_PROXY_BLOCK_DANGEROUS_CLOUD_CALLS`**

The `SELF_HOSTED_AGENT_PROXY_BLOCK_DANGEROUS_CLOUD_CALLS` environment variable turns on blocks against dangerous cloud calls in the self-hosted Agent Proxy, the public beta proxy for Claude Code self-hosted runners. The blocks are best-effort. Enable them before sessions are allowed to use the proxy's cloud identity, and at the same stage keep secret stores and other risky hosts out of that identity's entry in the secrets file.